`cache_control` breakpoints are the markers on content blocks at which Claude prompt caching writes entries, and a Messages API request may define up to 4 of them. Several breakpoints are worth setting when parts of the prompt change at different frequencies, as with tools that rarely change and context that updates daily. They also give the developer more control over exactly what gets cached. If automatic caching (a top-level `cache_control` field) is used in the same request, its breakpoint occupies one of the 4 slots.